**When a draft falls short in a Claude Managed Agents outcome, does the agent only hear "fail", or something more useful?**

It receives specifics. An outcome is a task graded against a rubric that you supply, and after each iteration a grader scores the work against that rubric. The gaps go back to the agent criterion by criterion. If your rubric asks for a numeric `price` column and the column holds text, that particular gap is what gets fed back for the revision. The grader is separate from the agent and runs in its own independent context window. Since each criterion is scored independently, vague criteria such as "data looks good" produce noisy loops.